At an architecture practice, one in-house plugin is blocked in Claude and a skill carries a **Caution** mark that keeps prompting questions from staff. Ingrid, the IT lead, has checked both and wants them cleared. She needs to know whether that's possible and who may do it.

Both marks come from skill and plugin security scanning on the Claude Enterprise plan. A version that the scan blocked can be allowed, and a warning can be removed from a version, where its banner shows the option. The permission is limited: Ingrid must be an Owner or Primary Owner, or hold a custom role with **Libraries** set to **Can manage**. She should allow a version only after reading its files and only if she trusts the source, because the decision applies to everyone with access.